Wanting streamed responses is no reason to give up the automatic tool loop in Go. Anthropic's Go SDK for the Claude API ships a streaming variant of its beta tool runner, the helper that executes tool calls and continues the conversation for you. Two names are involved: construct the runner with `NewToolRunnerStreaming()`, then iterate over it with `AllStreaming()`.